**Turns 1–20 came from Claude Opus 5, turns 21 onward from Claude Fable 5.1. If I fix a typo in turn 3, which thinking blocks are at risk?**

Only the ones from turn 21 onward. The prefix check compares the conversation ahead of a thinking block with the conversation record for that block. Claude Opus 5's blocks carry no such record for Claude Fable 5.1 to compare, so editing turn 3 leaves the blocks in turns 1–20 valid.

A conversation migrated from Claude Opus 5 can break only on the turns that Claude Fable 5.1 produces after the move. Turn 3 precedes those blocks, so the edit changes the history they were created on. Had you fixed the typo before Claude Fable 5.1's first turn, nothing would have been invalidated.